A person who has received a chart from Claude in chat on Claude.ai, for instance a plot of grant funders, may want a picture of it or a way to return to it later. Copying an image covers the first need, and saving the chart as an Artifact covers the second. Both choices are reached the same way, by hovering over the chart.